**Step by step: which file trade-study-report loads, and when**

The `trade-study-report` skill in Anthropic's Claude for Manufacturing plugin works in seven steps, from a matrix of weighted criteria and scored design options to a decision memo and comparison table. It loads its reference files at set points along the way.

**Steps 1 to 3.** The skill loads `reference/matrix-and-scoring.md`, which covers validating the matrix, citing scores, normalization and criterion direction (whether lower or higher is better). If no option has analysis results, the comparison still goes ahead. The skill tells Claude to run it on judgment alone and state that throughout, so that each score reads as judgment-based and is never passed off as analysis-based.

**Step 2.** The shared contract `../../shared/contracts/variant-manifest.md` is loaded for reading scores from a variant manifest, whether generated or hand-authored.

**Step 4.** The skill loads `reference/sensitivity-analysis.md`. This happens always, before the ranking is presented as final. The sensitivity analysis varies the weights across a plausible range and reports where the winner flips.

**Steps 5 to 7.** The skill loads `reference/decision-memo.md` for constraint compliance, the memo and the comparison table. The memo is written at Step 6, and its format follows an order of preference:

1. the plant's own memo template;
2. the format of prior trade studies, when the template is not available;
3. a neutral memo structure, with a statement that the plant's own format was not available.

On a fallback, Claude is to say which format it used, because the gaps list produced by the plugin's `onboarding` skill promises exactly this degradation.